**Worked example: registering and testing a telemetry destination with the Claude API**

An administrator wants to register an OpenTelemetry destination for her organization and confirm that it answers. The Claude API calls such a registration a telemetry destination.

She creates it, then lists the organization's destinations, which come back newest first. The list can optionally be narrowed to destinations that cover given workspaces.

```
POST /v1/organizations/telemetry_destinations
GET /v1/organizations/telemetry_destinations
```

Next she runs Test a Telemetry Destination:

```
POST /v1/organizations/telemetry_destinations/{destination_id}/test
```

The API sends one span named `anthropic.test`, using the destination's registered headers, once and with no retries, and reports what the destination answered. The response has status 200, but that alone tells her nothing, because the endpoint returns 200 whether or not the destination replied with a 2xx status. She reads `result` and finds the type `failure`, with the reason given in `error`.

To see what is configured, she calls `GET /v1/organizations/telemetry_destinations/{destination_id}`, which returns the configuration, the state and the most recent delivery results. The failed test has altered nothing: a test leaves the configuration, `state` and `delivery_health` as they were. She corrects the settings with `POST` on that same path, which can also change the state or the workspaces covered. Had she abandoned the destination, `DELETE` on the path would have removed it along with its workspace list.

She lets 10 seconds pass since the first test, because an earlier repeat on the same destination may be answered with status 429. This time `result` has the type `success`. The test would have been available even if the destination were disabled.